**Wording that stops a reviewer from holding findings back**

A developer wants uncertain and low-severity issues to appear in the review output, each labeled so that later code can rank them. Claude Sonnet 5 might otherwise drop findings that it places below a bar stated in the prompt. Anthropic recommends this language, which sets coverage as the goal:

```text
Report every issue you find, including ones you are uncertain about or consider low-severity. Do not filter for importance or confidence at this stage - a separate verification step will do that. Your goal here is coverage: it is better to surface a finding that later gets filtered out than to silently drop a real bug. For each finding, include your confidence level and an estimated severity so a downstream filter can rank them.
```